During a live auction, a bidding platform produces a one-line answer whenever a viewer asks about the lot on screen. Lots close within moments, and a late answer is useless. The developer picked a Claude model months ago for a different feature and never revisited the choice.

Picking the appropriate model is one of the most direct ways to reduce latency on the Claude API. Anthropic offers a range of models with different capabilities and performance characteristics, and the decision comes down to what the use case needs in speed and in output quality. For speed-critical applications, Claude Haiku 5.5 offers the fastest response times while maintaining high intelligence.

Trying it in the Python SDK means setting the model ID in the `client.messages.create` call:

```python
model="claude-haiku-5-5"
```

The developer should then confirm that the lot answers still meet the quality bar.